**Decision guide: who handles it, in what order, and for how long**

Founders in the Launch stage, the phase after the MVP, face sorting decisions about their own workload and about security. Anthropic's Founder's Playbook for building an AI-native startup gives guidance on each.

**Who should handle a piece of operational work?** After Claude Cowork has audited the founder's operational load, the playbook has it categorize the resulting inventory three ways:

- If the item can be automated entirely, it belongs in the automation category.
- If it needs a human but not necessarily the founder, it belongs in a middle category.
- If it genuinely requires founder judgment, it belongs in the third.

The middle category separates two questions: whether a person is needed, and whether that person must be the founder.

**Which security fixes come first?** The playbook's security exercise begins with a Claude Code security and compliance scan against the frameworks the target market requires. The founder passes the output to Claude and requests a prioritized security remediation sequence.

**What will an enterprise buyer's review need?** The same exercise has a second request. Claude is asked to list the documentation and controls the founder will need to produce to satisfy a prospective enterprise buyer's compliance review.

**Is compliance a project or a continuing activity?** The playbook advises building the compliance workstream into the development cycle instead of running it once. Its stated reason is that compliance documentation has to be continually maintained and updated.